# Questions about diagnosing a Claude Code configuration

**My plugin has a `commands/` folder, but it has no effect. Will Claude Code tell me why?**
From version 2.1.140 (May 12, 2026), it warned about one cause: `plugin.json` sets the key that matches a default component folder, and the folder is silently ignored as a result. The warning appeared in three places, `/doctor`, `claude plugin list`, and `/plugin`.

**How can I see what a plugin contains and what it costs in tokens?**
Claude Code 2.1.139 (May 11, 2026) added `claude plugin details <name>`, which listed the plugin's component inventory and its projected per-session token cost. LSP servers provided by the plugin joined that output, and the `/plugin` details pane, in 2.1.142 (May 14, 2026).

**What does "use a command-type hook instead" mean?**
It means a prompt-type or agent-type hook is configured for `SessionStart`, `Setup`, or `SubagentStart`. Version 2.1.142 improved the hook configuration error so that this case showed that clear message. The fix is to make the hook a command-type hook.

**The problem showed up over several sessions. Can one report cover them?**
Version 2.1.141 (May 13, 2026) let `/feedback` include recent sessions for issues spanning more than the current one. The available windows were the last 24 hours or the last 7 days.